Bluefish is a plugin listed in the Claude marketplace at claude.com/marketplace/plugins/bluefish. Its tagline reads "Agentic Marketing for the Fortune 500". The plugin brings Bluefish data directly into Claude, and the listing presents its purpose as grounding every AI marketing decision in that data. An "Add to Claude" link on the listing page is the entry point for adding it.